**How to run Canopy's sprint planning test**

Scenario 2 of the final integration test in the Canopy build plan (`prompts/canopy/BUILD_PLAN.md`, in Anthropic's archived riv2025-long-horizon-coding-agent-demo repository) checks the sprint workflow of the JIRA-like app. It follows scenario 1, in which a first-time user creates a project and a first issue.

**Set up.** Create the project "Sprint Test" with key "SPR" and add 5 issues with different story points. Open the Backlog view and confirm that all of them appear. Issue types are marked by icons from Lucide React (20px default, 16px small, 24px large, 2px stroke): Epic is a lightning bolt, Story a bookmark, Bug a bug icon, Task a checkbox and Sub-task a smaller checkbox.

**Plan.** Create "Sprint 1", drag 3 issues into it and check that the story point total updates. The drag should give staged feedback. Picking up scales the item to 1.02 with more shadow and a slight rotation (100ms), and opacity falls to 0.9 while it moves. The target shows a border highlight and background tint, and the drop snaps into place with a 200ms spring. An invalid drop produces a 300ms shake.

Outside this scenario, the plan also offers bulk operations: issues selected by checkbox, Cmd+click or select-all-visible can have their sprint, assignee, priority, labels or status updated together, or be deleted after confirmation.

**Run.** Click "Start Sprint", confirm the sprint is active, and verify that the Board view shows only sprint issues. Drag one from "To Do" to "In Progress" and check the status in its detail.

**Finish.** Move every issue to Done, click "Complete Sprint", and confirm that the completion dialog shows stats.